Claude Duet's browser, the cloud browser this research preview uses for websites without a connector, handles passwords apart from your conversation. When a site asks for one, you type it into a separate form on your device. The form sends the password straight to the browser, which is designed to keep it out of your chat with Claude Duet. While browsing, Claude Duet aims to follow the rules that sites set for agents.